**Session lifetime in self-hosted Claude Managed Agents**

Sessions in self-hosted Claude Managed Agents, along with their history, stay in your database until you delete them. Age plays no part: the server doesn't remove a session for being old. The same rule covers archived sessions and sessions that were never archived, so a session archived long ago is still in the database unless someone has deleted it.